Rotating the tunnel token of an MCP tunnel on Claude Platform (research preview) can be done through the setup component: re-run `setup init` with a changed version string, and the new value triggers the rotation. Deployments built from the Helm chart or the Docker Compose example start that string at `1`, although the command itself sets no default. The change-detection flag is `--token-version`.